Can a Claude Console organization, without a Claude Enterprise scoped key, manage spend limits through the API? Some can. Organizations that have access may authenticate with their own admin credential to set, read, list or delete a limit, at the organization level or for a workspace. The access comes from an early-access preview open only to some Console organizations, and it applies to the spend limit endpoints found at `client.beta.organization.spend_limits` in current Anthropic SDK releases.